**Is there any API that takes uploaded Claude files on every platform?**

*I maintain a small wrapper library and want the default behavior to be whatever has the widest support.*

Default to the Messages API. It is the one API through which the Files API is Available on all four platforms, for all models:

- the Claude API
- Claude Platform on AWS
- Claude Models on Google Cloud (Anthropic managed)
- Microsoft Foundry (hosted on Anthropic)

With it, a request refers to an uploaded file by `file_id` in a `document`, `image` or `container_upload` block, on any model that supports the file's type. Managed Agents, the other API that uses these files, is listed on the first three platforms but not on Microsoft Foundry (hosted on Anthropic).